# Design note: history, compaction and tool state in a long BetaToolRunner session

This note describes a long-running agent built with the Anthropic TypeScript SDK's beta `BetaToolRunner`, using the `inline-tools-2026-09-15` beta so that tools can be added or removed as messages through `addTools()` and `removeTools()`.

**Adding context.** New information enters the conversation history through `pushMessages()`, which takes one or more messages as separate arguments.

**Shrinking context.** When the history grows long, the agent calls `compactBeforeNextTurn()`. The compaction is queued until the current turn has finished. Its config matches the `compaction` param of `messages.create()`, and the default is `{ type: 'summarize' }`.

```ts
for await (const message of runner) {
  if (hasNewFacts()) {
    runner.pushMessages({ role: 'user', content: 'Please also consider this information...' });
  }
  if (historyIsLong()) {
    runner.compactBeforeNextTurn({ type: 'summarize' });
  }
}
```

Here `hasNewFacts()` and `historyIsLong()` are application checks.

**Tool state in the runner.** After `removeTools()`, the tool remains removed no matter how the message history changes afterward. The way to bring it back is to pass it to `addTools()` again. Resetting `tools` with `setMessagesParams()` does not undo inline additions or removals; it also misses the prompt cache and is permitted only on a runner created with `thread: false`, which sends the full history on each request.

**A rare gap.** A compaction response can occasionally arrive without `tool_changes` even when the messages it summarized contained tool additions or removals. In that case the model reverts to the set in `tools`, and `BetaToolRunner` has no detection for it. An agent that needs its changes restored should call `addTools()` or `removeTools()` once more after such a compaction.